Organization settings > Connectors is where a Claude Team or Enterprise organization sees which connectors it has and removes any of them. A connector links Claude to an outside service, and the list may not start empty. Many new organizations begin with some connectors already enabled, including Slack, Gmail, Google Calendar and Google Drive. HIPAA-ready organizations and K-12 education organizations don't start with these connectors.